**Q: I used AI on part of a report and want to say so honestly. Would a line like "AI was used" be enough, or is there guidance on doing it better?**

There is guidance, and it aims for more specificity than a one-line note like that. Claude Academy's AI Fluency collection includes "Writing an AI diligence statement", which teaches you to create disclosures of AI use in your work that are both transparent and specific. An AI diligence statement is that kind of disclosure. For your report, this is the piece to consult before you write up how AI was involved.